A meal-planning app uses the Claude API in two places. Users tap a button for a recipe and wait on screen, and a background job relabels the recipe archive. The founder has heard of a half-price mode and wants to send everything through it.

That mode is batch processing, which takes 50% off every token in a request. Its results arrive asynchronously within 24 hours. The 24-hour window is an expiry and not an SLA (service-level agreement), so it should not be read as a delivery promise to build a user experience on.

User-facing work should stay synchronous, which covers the recipe button: those calls remain ordinary requests. The archive relabeling is a backfill with nobody waiting, so it suits a batch, and the app can pick up the results whenever they arrive.